**A recurring job's end age and unfired one-shot jobs (TypeScript Agent SDK)**

Creating a one-shot scheduled job with the Claude TypeScript Agent SDK can also reveal other session-only one-shot jobs that haven't fired yet. The result may list as many as 10 of them, with an `id`, `humanSchedule` and `prompt` for each, under `otherOneShots`. For a recurring job, the age at which it ends can be reported on Claude Code v2.1.330 or later, under `maxAgeMs`. Both are optional parts of `CronCreateOutput`, which the `CronCreate` tool returns.

```typescript
function listPending(output: {
  otherOneShots?: Array<{ id: string; humanSchedule: string; prompt: string }>;
}) {
  for (const job of output.otherOneShots ?? []) console.log(job.id, job.humanSchedule, job.prompt);
}
```